Nearly everything passes in the eval for a storefront tool that has the Claude API write discount-calculation functions, yet merchants keep reporting wrong totals on stacked coupons. Each case is scored by two unit tests, both using a single coupon.

A test-based grader, one that scores an output by running tests on it, is too lenient when the tests are not thorough enough to catch wrong answers. There is a direct way to find out: write a deliberately wrong-but-plausible answer and confirm that it fails. The developer hand-writes a function that applies only the first coupon and feeds it to the grader as though the model had produced it. If it passes, the tests need more coverage, such as a stacked-coupon case, until the planted wrong answer is rejected.